**No status code in a refused artifact fetch**

If the address configured as Claude Code's proxy isn't an HTTP proxy, or the proxy isn't running, the request for a tunnel to the artifact host may get no HTTP status line back. Those two conditions are what to verify when the "proxy refused the connection" error has no number like 403 or 407 to report. In place of the status, Claude Code writes `unreadable reply`, or some other phrase whose last words are `readable reply`.